# Briefing: From a Column Profile to Analysis Choices with /explore-data

**Subject.** The explore-data skill belongs to the data plugin in the anthropics/knowledge-work-plugins repository on GitHub. One of its stated uses is deciding which dimensions (categorical attributes for grouping or filtering) and metrics (quantitative values for measurement) to analyze. Its other stated uses are encountering a new table or file, checking null rates and column distributions, and catching data quality problems like duplicates or suspicious values.

**Looking across columns.** Once individual columns have been profiled, the skill turns to how they relate. It names five things to look for:

- Foreign key candidates are ID columns that might link to other tables.
- Hierarchies are columns that form natural drill-down paths, such as country > state > city.
- Correlations are numeric columns that move together.
- Derived columns appear to be computed from other columns.
- Redundant columns carry identical or near-identical information.

**What gets recommended.** Working from the column profile, the skill has Claude make five kinds of suggestion. The best dimension columns for slicing data are categorical columns with reasonable cardinality, which it puts at 3-50 values. Key metric columns are numeric columns whose distributions are meaningful. Time columns are suggested when they suit trend analysis. Natural groupings or hierarchies are suggested when they are apparent in the data. Potential join keys are ID columns and foreign keys linking to other tables.

**Where the two steps overlap.** Hierarchies appear both among the patterns to discover and among the recommendations, and ID columns appear first as foreign key candidates and then as potential join keys.